Applied and granted are different states for an end customer seeking zero data retention (ZDR) through a product built on Claude Platform. A platform that turned ZDR on as soon as the application went in would skip a required verification. What it has to confirm first is the customer's data retention exemption, and the value it needs to see there is `active`.